**Forum thread: "Does a 1.x install of `anthropic` use the `2026-10-21` API version?"**

*Original post.* Our service calls the Claude API through the Anthropic Python SDK, and we are still on a 1.x release. Nobody on the team remembers choosing an API version. Are we already on `2026-10-21`, and if not, will the next 1.x release get us there?

*Accepted answer.* You are not on it. Each call to the Claude API is made under some API version, and when the call goes through the Python SDK, the SDK's major version (the first number in its version string) determines which one. A major version sends whichever API version was current on the day that major version was released. That explains why nobody recalls picking one: it came with the package.

For `2026-10-21` specifically, the earliest release of the `anthropic` package that uses it is 2.0.0. Anything numbered below 2.0.0, your 1.x release included, does not. A further 1.x release keeps the same major version, so it is not the route. You reach a newer API version by upgrading to a newer major version of the SDK.

*Follow-up from the poster.* How do I confirm which release the service really loads?

*Reply.* Ask the running process:

```python
import anthropic

print(anthropic.__version__)
```

The output is the SDK version in use at runtime, which is the number that matters here. It is the package version and not the API version, so compare it against 2.0.0: a lower number means your requests are not yet using `2026-10-21`.